A birdwatching app lets Claude search the web for recent sightings through the Claude API. Some follow-up requests fail with `was found without a corresponding ... block`, and the developer can't tell why.

A `server_tool_use` or `mcp_tool_use` block that has no result block marks a server tool still waiting to run, and the error says the follow-up request is keeping it from running. Read the error text and the previous `stop_reason`, then apply the first case that matches:

1. The message ends with ``but no `<name>` tool was provided`` or `is not available after the last message`: send the same `tools` array as before, and the same `mcp_servers` for an MCP tool.
2. `stop_reason` was `tool_use`: send only `tool_result` blocks, one per client `tool_use` block.
3. `stop_reason` was `pause_turn`: remove the added user message, so that the paused response ends the request as an `assistant` message.